**Briefing: the On-Call Kit's loop and its fictional sample thread**

The On-Call Kit (anthropics/oncall-kit) is Anthropic's reference implementation for putting Claude in a team's incident channel. Its README says that it is not maintained and is not accepting contributions. The kit describes a loop in which an alert fires, Claude investigates and posts a first-pass diagnosis with a link behind every claim, a human decides what to do, and Claude then watches the fix land and writes down what was learned.

Along with its playbooks, templates and guided setup, the repository ships test fixtures, which are made-up files rather than records of real events. The directory `test-fixtures/corpus/threads/` holds fictional incident threads, and `INC-2039.md` is one example. Its title carries the label "FICTIONAL — test fixture" beside the date 2026-06-14.

Claude does not appear in INC-2039. The thread has two participants, an `alerts-bot` and a human responder named Priya Shah, and it shows a short incident record written by that responder. The bot announces that `deploy-lag` is firing, and Shah acknowledges it. She then names what she examined: error rate by release tag, the difference between the release and the one before it, and canary results in the pipeline. The root cause she records is "migration step slow; deploys queued behind it," and her fix is "split migration." Her last message, marked `+31m`, states "metrics back to baseline. resolving."

The record therefore runs from alert to acknowledgement, investigation steps, root cause, fix and a baseline check before resolution. Because the thread is an invented fixture, its alert, its cause and its `+31m` timestamp describe no real outage.